**Does editing a Claude Code subagent require a restart?**

Usually it doesn't. A new or changed subagent file, whether you saved it or Claude wrote it, is noticed in a few seconds, and the following delegation runs with the new definition. A restart is needed when the file sits in the `.claude/agents/` folder of a directory brought in through `--add-dir` or `/add-dir`, or when the session was started with `--disable-slash-commands`, which leaves the directories unwatched. The automatic pickup comes from Claude Code watching `.claude/agents/` and `~/.claude/agents/`.